The Go toolchain on a greenhouse-monitoring developer's Linux box is version 1.24. She wants a terminal tool for trying Claude API requests and planned to compile it herself.

That tool is `ant`, the Claude Platform CLI. Building it from source with `go install` requires Go 1.26.11 or later, so her toolchain is too old for that route. There are three ways to install it:

```bash
# Install script: macOS, Linux, WSL
curl -fsSL https://platform.claude.com/install/ant.sh | sh

# Homebrew: macOS
brew install anthropics/tap/ant

# From source: Go 1.26.11 or later
go install github.com/anthropics/anthropic-cli/v2/cmd/ant@latest
```

On Linux the curl script is her direct path, since the Homebrew route is listed for macOS. If she still prefers compiling, she can upgrade Go to 1.26.11 or newer and run the third command. A teammate on a Mac could pick either the script or Homebrew.